**I called `forkSession()` in the TypeScript Agent SDK. How do I keep talking in the fork? I also figured I could rewind its files to one of the parent's checkpoints.**

`forkSession()` resolves to `{ sessionId }`, the UUID of the new session. Pass that value as `resume` to continue the fork:

```typescript
import { forkSession, query } from "@anthropic-ai/claude-agent-sdk";

async function continueFork(originalId: string) {
  const { sessionId } = await forkSession(originalId);

  for await (const message of query({
    prompt: "Try the other design",
    options: { resume: sessionId },
  })) {
    console.log(message);
  }
}
```

The rewind won't work, though. A fork gets a copy of the transcript, but the original session's file checkpoints are not part of it. Any checkpoint captured before the fork is therefore unavailable as a rewind target in the new session.